**Reaching beyond an agent's built-in tools**

Built-in tools let a Claude Agent SDK agent run scripts and read or write files, as the Claude Cookbook's chief of staff example does in Python with Bash, Read and Write. When the agent also has to talk to an outside service, use a custom integration or draw on an external data source, it needs a way to connect to those systems. The mechanism that the Cookbook points to for this is a Model Context Protocol server, usually shortened to MCP server.